**Retries that were configured but never sent**

The shared HTTP client of a school-lunch ordering system is set to three automatic retries. Even so, its logs show a single `502` from `https://auth.claude.com/v1/oauth/par`, with no string `error` in the body and no second attempt.

For Claude Platform OAuth, a Beta Service, an HTTP client's automatic retries might not run for such a response. This applies to `429` and `5xx` replies without a string `error` from the pushed authorization request (PAR) and token endpoints. The app should send each retry from its own code, use backoff between attempts, and wait at least as long as any `retry-after` header says.

Two cases stay out of that loop. A `501` means Anthropic has turned the endpoint off, so it isn't retried. A failed refresh, whatever its status, follows the separate handling for refresh failures.